An application that needs Claude to reason before answering can use a Haiku model (`claude-haiku-4-5-20251001` or `claude-haiku-5-5`) or a Sonnet model (`claude-sonnet-4-6`, `claude-sonnet-5`, `claude-sonnet-5-5` or `claude-sonnet-5-6`). The Opus choices are `claude-opus-4-5-20251101`, `claude-opus-4-6`, `claude-opus-4-7`, `claude-opus-4-8`, `claude-opus-5`, `claude-opus-5-5` and `claude-opus-5-6`. It can also pick `claude-mythos-preview`, `claude-mythos-5`, `claude-mythos-5-1`, `claude-mythos-5-2`, `claude-fable-5`, `claude-fable-5-1` or `claude-fable-5-2`. All of these Claude API model IDs support the thinking feature.